**I exported an access token to update our Claude Console org's IP allowlist, yet the Python SDK seems to keep authenticating with my old key. What am I missing?**

Check whether `ANTHROPIC_API_KEY` is still set. The SDK and the `ant` CLI look for a token in `ANTHROPIC_AUTH_TOKEN` and for a key in `ANTHROPIC_API_KEY`. If both variables exist, the key wins and is the credential sent. Remove it so the token is used:

```bash
unset ANTHROPIC_API_KEY
```

This precedence is important for the beta IP allowlist Admin API, because a Claude Console organization replaces its list with an access token. With only `ANTHROPIC_AUTH_TOKEN` in the environment, `anthropic.Anthropic()` picks up the token without extra arguments.